Dalia runs a small chain of bakeries and pays for ads on Google and Meta. She already works with Claude and wonders whether there is an add-on that would let it look at her marketing numbers and help with her campaigns.

One such add-on is Toffu, a plugin listed on the Claude marketplace at claude.com. Its listing describes it as "Your AI marketing teammate" and says that it "pulls analytics and runs ad campaigns across Google, Meta, LinkedIn, and more." That description names both platforms Dalia advertises on, and it covers both jobs she has in mind: getting analytics and running campaigns. To start, she opens the Toffu listing at https://claude.com/marketplace/plugins/toffu and uses its "Add to Claude" link, which opens in a new tab.